An old deploy log at a car-wash subscription app mentions an ID starting with `fdrl_`, and a new engineer wants to learn what it was called. She lists the organization's access grants on Claude Platform and the ID is nowhere in the results.

An `fdrl_...` ID belongs to a Workload Identity Federation (WIF) federation rule, which binds an identity provider to a service account. If the rule was archived, its absence is expected. Archiving is a soft delete, and the Claude Admin API leaves archived resources out of list responses by default. Passing `include_archived=true` on the list request brings them back in.

The same default and the same option apply to the lists of service accounts (`svac_...`) and federation issuers (`fdis_...`). The request needs an `org:admin` OAuth token, because these endpoints do not accept Admin API keys.